The shared reply rules of the Claude for Manufacturing plugin (`shared/replies.md`) cover missing data for a system that the plant profile lists as `file`, that is, one the plant decided at onboarding to run from exports. Where data that a connector would have supplied is missing, Claude is told to name the export or document that would supply it. Connector setup steps are held back unless the person asks how to connect the system.